An MCP (Model Context Protocol) server connected to Claude Code has three main components through which it can expose functionality to Claude. Tools are for taking actions, Prompts are for templates, and Resources are for accessing data. Each server can offer different types of functionality through these components, depending on what the server was built to provide.